**If someone turns my app down on Claude's approval page, do I still get `state` back?** *I need to know which parameters my parser can count on.*

Yes. In Sign in with Claude, a Beta Service whose parameters can change, `auth.claude.com` puts `iss` and `state` on the redirect to your redirect URI for approvals and for declines. The difference is the rest. An approval carries a one-time `code`:

```text
https://app.example.com/claude/callback?code=AUTH_CODE&iss=https%3A%2F%2Fidentity.anthropic.com%2Fusers&state=RANDOM_STATE
```

A decline has no code, and carries `error` and `error_description` instead:

```text
https://app.example.com/claude/callback?error=access_denied&error_description=the+user+declined+the+request&iss=https%3A%2F%2Fidentity.anthropic.com%2Fusers&state=RANDOM_STATE
```

Still verify `state` and `iss` on every callback, and stop if either one is missing or doesn't match.